Kwame runs a small print shop and knows that some of his weekly chores could be automated. Every time he sits down to choose one, he ends up with a scattered list and no decision.

The exercise "Mapping automation opportunities" in Claude Academy's AI Fluency for Small Businesses course gives him a structure. Its purpose is to identify which repetitive tasks in a business are good candidates for AI automation, and it has three parts. In Part I, Kwame audits his repetitive tasks. In Part II, he categorizes them by AI-appropriateness as "AI can handle," "AI can assist, human decides" or "Human should handle." In Part III, he prioritizes, choosing a single task to automate from the first two categories. The exercise belongs to the lesson "Tying it all together."